**Getting an agent logged in to Linear's MCP server**

This Claude Managed Agents declaration names an MCP (Model Context Protocol) server but carries no login:

```json
{
  "mcp_servers": [
    { "type": "url", "name": "linear", "url": "https://mcp.linear.app/mcp" }
  ],
  "tools": [
    { "type": "mcp_toolset", "mcp_server_name": "linear" }
  ]
}
```

To authenticate it, store a token in a vault under an `mcp_server_url` that matches the server, and the platform injects the token on connection. No alternative method exists. The credential's type is either `static_bearer` or `mcp_oauth`, and `mcp_oauth` adds auto-refresh through the standard OAuth 2.0 `refresh_token` grant.